`global` is the final fallback for where inference runs on Claude Platform on AWS. It takes effect only when the request carries no `inference_geo` value and the workspace has no default configured. If the workspace does have one, a request without the parameter uses it. That default is the `default_inference_geo` setting, which is available on the platform together with `allowed_inference_geos` as the workspace-level controls for inference geography.